**Moving API-key traffic to Google Cloud**

Moving from an existing Anthropic organization is the path for code that uses neither Google Cloud offering of Claude today, meaning code that authenticates with an API key and sends requests to `api.anthropic.com`. The destination of that move is Claude Models on Google Cloud (Anthropic managed), the offering in which Anthropic operates the Claude API and you use it through your Google Cloud project.